With `ant apply`, the `ant` CLI lets you keep agents, environments and other Claude Managed Agents resources as version-controlled files in your repository. After it runs, `claude-lock.json` holds the resulting IDs. Every entry under `resources` is named after its file, for example `./agents/summarizer.md`, and has an `id`. Those agent and environment IDs are what you pass when starting a session:

```bash
ant beta:sessions create \
  --agent agent_011CYm1BLqPXpQRk5khsSXrs \
  --environment-id env_01595EKxaaTTGwwY3kyXdtbs \
  --title "Summarization task"
```